The plant accountant at a furniture factory looks after both warehouse stock and the machinery on the floor, and he wants to know what control testing will focus on for each. In Anthropic's finance plugin, the audit-support skill maps account types to key assertions, the qualities of an account that are identified during SOX 404 scoping and that controls must address. For inventory, the skill lists existence, valuation and completeness. For fixed assets, it lists existence, valuation, completeness and rights. The first three are common to both accounts, and rights is the one addition for fixed assets. When the accountant documents controls, the stock needs coverage of three assertions and the machinery needs coverage of four. The skill says that qualified financial professionals should review all testing workpapers and assessments.